Priya maintains an insurer's claims API and wants a script to inspect each endpoint file after Claude changes it. When the script finds a problem, she wants the change reversed. She wonders how her check can roll the edit back.

In Claude Code, the feature for this is a hook, a command that runs on each action that matches it. A `PostToolUse` hook runs after the edit, so it cannot undo it. What it can do is tell Claude what went wrong. The script writes its message to stderr and exits with code 2, and that exit code puts the message in front of Claude, which can then fix the offending line:

```bash
echo "secure-api-review rule 4: a pii field reaches a log or an error message." >&2
exit 2
```

Priya therefore drops the rollback idea and writes a message clear enough for Claude to act on.